For statistics on an environment's self-hosted work queue, Rust code using the Anthropic Rust SDK requests `GET /v1/environments/{environment_id}/work/stats` with `stats(WorkStatsParams)` and receives `BetaSelfHostedWorkQueueStats`. For the items themselves, `GET /v1/environments/{environment_id}/work` via `list(WorkListParams)` gives `Page<BetaSelfHostedWork>`. A single item at `/v1/environments/{environment_id}/work/{work_id}` is read with a `GET` via `retrieve(WorkRetrieveParams)` or changed with a `POST` via `update(WorkUpdateParams)`, and either call gives `BetaSelfHostedWork`. These beta methods live on `client.beta().environments().work()`.

```rust
// params is a WorkStatsParams
client.beta().environments().work().stats(params).await
```